**Q: Claude Tag won't accept my gateway URL, which has a port number and a path at the end. What format does it want?**

Only the host, over HTTPS. A gateway address in Claude Tag's **Federated agent access** has no path, no port and no trailing slash, and its domain name needs at least two labels (the dot-separated parts of a name). A valid address looks like this:

```
https://gateway.example.com
```

Extra parts bring up the field message "Enter only the host, like https://gateway.example.com, with no path, port or trailing slash." The host must also be the public address your gateway answers on. IP addresses, private-network names, Anthropic-owned hosts and hosts cloud providers use for token exchange are rejected.